Two colleagues at an engineering firm are treated differently for the same company plugin, and Daniel at the help desk wants to know what the baseline for everyone is supposed to be.

For an organization-owned Plugin, the Plugins API (Claude Enterprise organizations only) reports that baseline in `organization_installation_preference`. It is the organization-wide installation setting, and every member gets it unless an RBAC Group they belong to holds its own setting. The value comes from one of two places: the Plugin's own setting, or the default of the plugin marketplace it lives in.

So Daniel reads the field to learn what an ordinary member receives. If one colleague's experience departs from it, the next thing to check is whether that person belongs to an RBAC Group with a setting of its own for the Plugin.